The `/core` entry of the TypeScript Agent SDK (`@anthropic-ai/claude-agent-sdk/core`, v0.3.282 or later) is the import path for applications that bundle the SDK. It exports the same `query()`, `startup()`, `tool()`, `createSdkMcpServer()`, `resolveSettings()` and `matchDeniedModels()` functions as the root entry. It also exports the functions that rename, tag, archive and delete sessions, the `AbortError` class, the runtime constants and every type.

```typescript
import { query, tool, createSdkMcpServer, AbortError } from "@anthropic-ai/claude-agent-sdk/core";
```